Reproducing the checkpoint's root hash from any one of an event's rebuilt leaf hashes shows that the Activity Feed served what the log committed. Failing to reproduce it from all of them shows the opposite. Before trusting the root you compare against, confirm which checkpoint it comes from: an unfamiliar one needs its origin line and signatures checked and a consistency proof linking it into your history. The hashes you climb from the event's index form the audit path of an inclusion proof from the beta Access Transparency transparency log on the Compliance API.